A founder selling a grant-writing service notices that each proposal involves three different jobs: gathering facts, checking the draft and writing it. He asks whether one agent has to do all three.

The examples bank in Anthropic's launch-your-agent skill offers another shape on Claude Managed Agents, the "Specialist team" archetype. It is a coordinator that delegates to a small roster of scoped specialists (research / review / write) working in parallel. The pattern comes from the CMA_coordinate_specialist_team cookbook, which teaches a multiagent coordinator with three scoped specialists, so his three jobs line up with the roster.

For later versions, the bank lists two next directions: giving each specialist its own model and tools, and adding an escalation tier on Opus.